**`view` comes first in a syntax-error fix**

`view` is the first command that `claude-opus-5-6` sends in an example exchange where it has the text editor tool and is asked to fix a syntax error in `primes.py`. The Claude Messages API response has `stop_reason: "tool_use"` and two content blocks, a text block followed by this one:

```json
{
  "type": "tool_use",
  "id": "toolu_01AbCdEfGhIjKlMnOpQrStU",
  "name": "str_replace_based_edit_tool",
  "input": {"command": "view", "path": "primes.py"}
}
```

Once the application returns the file's contents, the model identifies the error and issues `str_replace` to correct it.